**Capturing a subagent's ID in Python (Claude Agent SDK)**

Resuming a subagent requires its ID, which appears as text in the result of the Agent tool. To capture it, go through the `content` of each streamed message, normalize each result's content into a list because it does not always arrive as one, and run `re.search` on the text parts. The blocks to examine are instances of `ToolResultBlock`.

```python
for block in getattr(message, "content", None) or []:
    if isinstance(block, ToolResultBlock):
        parts = block.content if isinstance(block.content, list) else [{"text": block.content}]
        for part in parts:
            if match := re.search(r"agentId:\s*([\w-]+)", part.get("text") or ""):
                agent_id = match.group(1)
```